**Our 45 MiB slide deck came back `not_checked`. Is it corrupted?**

That result points to size rather than damage. When the Claude Compliance API reports Microsoft Purview sensitivity labels (in beta for Claude Enterprise), `not_checked` means Anthropic didn't read the labels, as happens with files over 30 MiB, or that the read didn't finish. Your deck exceeds that threshold.

A damaged file belongs under a different value, `unreadable`, which says Anthropic couldn't read a label. Password-protected files and older-format Office files are other examples of that case. The third non-`found` value, `not_applicable`, marks a kind of file that Anthropic doesn't read labels from, such as an image.